# Troubleshooting: verifying a Claude Tag federated connection

These entries cover Federated agent access, in which Claude Tag presents Anthropic-signed identity tokens to your gateway, AWS role, Google Cloud identity or authorization server.

**I can't tell whether the connection works.** Go to a Slack channel where the connection applies and ask Claude to make a small request. Compare Claude's reply with the logs of the target system.

**My connection has no connection check.** The console offers that check only for gateways. It confirms one thing: the gateway rejects a token whose subject isn't your organization. AWS roles, Google Cloud identities and authorization servers have no connection check, and Anthropic does not review your gateway, trust policy or authorization server. The remaining verification is yours.

**I want to test an AWS trust policy.** In the **Cloud roles** table, use **Check trust policy** in the role's row and paste the policy. It is checked in your browser against the token format for that connection, and running the check changes nothing about the connection.

**My gateway's logs show the same token on several requests.** This is expected. Claude reuses a token for one session's requests to the same gateway for about five minutes. Reuse ends sooner if the gateway answers 401 to that token.

**My gateway's logs show many different tokens from one session.** This is also expected, because a busy session can use many tokens at the same time.

**Should my authorization server expect repeats too?** The reuse behavior belongs to gateways. Authorization servers, AWS roles and Google Cloud identities use each token for one exchange.